A scientist choosing among projects makes better choices by evaluating several in parallel and setting their risk profiles side by side. The plan should also allow for movement, because assumptions about technical capability may improve as methods advance. This advice comes from Risk Assessment and Assumption Analysis, Skill 2 of the scientific-problem-selection skill in Anthropic's bio-research plugin, where it appears as the principles "Compare Risk Profiles" and "Risk Can Change."